`errors.As` is the pattern for handling Claude API errors in the Anthropic Go SDK. It extracts the `*anthropic.Error` from a returned `err`, after which `RequestID` gives the request's ID, `DumpRequest(true)` gives the serialized HTTP request, and `DumpResponse(true)` gives the serialized HTTP response. For an error status, `err.Error()` includes the status code and any request ID.

```go
if err != nil {
	var apierr *anthropic.Error
	if errors.As(err, &apierr) {
		println("Request ID:", apierr.RequestID)
		println(string(apierr.DumpRequest(true)))
		println(string(apierr.DumpResponse(true)))
	}
	panic(err.Error())
}
```